For a Java job that creates a batch on the Claude API and later reads its results, the relevant classes are kept apart from the everyday message types. The Java SDK groups them in a subpackage for the Batch API: the parameter types `BatchCreateParams` and `BatchResultsParams`, plus `MessageBatch` and `MessageBatchIndividualResponse`. The subpackage's full name is `com.anthropic.models.messages.batches`, and one wildcard import covers all four.

```java
import com.anthropic.models.messages.batches.*;
```